**Edits that the API response leaves unnamed**

Treating the Claude API's diagnosis as a complete list can hide work. With preserved thinking, on models such as Claude Sonnet 5.5, a request might carry a changed system prompt, an altered first message and a removed text block together. The response reports only the earliest of these, because the diagnosis header gives the cause for the first `thinking` block that failed. The remaining edits surface only by diffing the two requests with `prefix_diff.py`. The clue that such a diff has more to show is the reported kind, which reads `multiple`.